**Coming from Ruby: do PHP arguments keep the underscores?**

*In Ruby I pass `max_tokens` and `output_config` to Claude. I was about to type the same names into PHP.*

Change them first. The Claude PHP SDK spells those two request parameters as camelCase named arguments of `$client->messages->create()`: `maxTokens:` and `outputConfig:`. Messages are plain arrays with `'role'` and `'content'` keys.

```php
$message = $client->messages->create(
    maxTokens: 1024,
    messages: [
        ['role' => 'user', 'content' => 'Extract the contact details from this note: ...'],
    ],
    model: 'claude-opus-5-6',
    outputConfig: OutputConfig::with(format: JSONOutputFormat::with(schema: $schema)),
);
```

In this structured outputs request, `$schema` is your JSON schema as an associative array, and Claude's response follows it. `OutputConfig` and `JSONOutputFormat` are imported from `Anthropic\Messages`. Property names inside the schema stay as you define them, for example `plan_interest`.